A build engineer named Tomasz is about to rename a helper that appears in both ordinary Kotlin files and Kotlin scripts. Before he touches it, he would like Claude to find every place it is used and to catch errors right away, and he needs to know whether both kinds of file are covered.

Both are handled by the Kotlin LSP plugin in the Claude marketplace. The plugin includes a single skill, named `kotlin-lsp`, which works through kotlin-language-server. According to its description, the skill gives Claude instant error detection, go-to-definition, find-references and type info for `.kt` and `.kts` files. Find-references addresses his search for usages, and error detection addresses mistakes in the code. The skill's description also lists phrases that trigger it, and one of them is "kotlin lsp", which Tomasz can include in his request to Claude.